`"standard_only"` is a value of the Claude Messages API `service_tier` parameter. It limits the request to standard tier capacity, so none of the organization's Priority Tier capacity (the committed tokens per minute of the legacy prioritized tier, no longer sold) is spent. With the Anthropic Python SDK:

```python
client = anthropic.Anthropic()

message = client.messages.create(
    model="claude-opus-4-8",
    max_tokens=1024,
    messages=[{"role": "user", "content": "Hello, Claude!"}],
    service_tier="standard_only",
)
```